**Which value of `prefix_mismatch_behavior` makes `organization_binding_mismatch` go away on Claude Sonnet 5.5? I've tried both.**

Neither value will. On the Claude API, `prefix_mismatch_behavior` decides what happens when the conversation before a replayed thinking block was edited: `"error"` rejects the request and `"drop_block"` discards the block. An `organization_binding_mismatch` drop has a different cause. The Claude Sonnet 5.5 block was sent by an account that neither produced it nor is linked to the producer. That is routing between accounts, so the setting has no effect on it.

Look at which account sends each request. The reasoning is kept when the conversation stays on the producing account or a linked one. If the same routing worked before, note that thinking blocks from models earlier than Claude Sonnet 5.5 are not bound to an account this way.